**Several environments on one GKE cluster**

When a cluster hosts more than one self-hosted Claude Managed Agents environment, every one of them is switched to Agent Sandbox `v1beta1` separately, with the namespace, Helm release, values files and `--set` options that belong to it. Warm pools go first, the chart upgrade follows, and a restart of the dispatcher and any egress gateway finishes the job. With namespace and release both named `cma`, working in the top directory of the server's release archive:

```bash
kubectl -n cma delete sandboxwarmpools --all
helm upgrade cma kubernetes/chart --namespace cma -f cma-values.yaml --wait
kubectl -n cma rollout restart deployment
```

This sequence is step 3 of the move, "Switch each environment."